**Porting from Messages API: my parser looks for `advisor_tool_result` blocks. Will Managed Agents sessions send those?**

They won't. The advisor exists both as a server tool on the Messages API and as a setting in Claude Managed Agents (beta), and the two differ in delivery and configuration. In Managed Agents, advice arrives through thread events, specifically an `agent.thread_message_received` event on the primary thread, so your parser needs to watch for that. Configuration is smaller too: the `advisor` setting has no `max_uses`, `max_tokens`, or `caching` fields. All it takes is a type and a model:

```json
{ "type": "enabled", "model": "claude-opus-5-6" }
```

That object is the value of `advisor` in the agent's `multiagent` block. Amazon Bedrock has no advisor models for Managed Agents.